Priya uploads a chord chart to her music school's arranging assistant and tells her colleague Tomás to have a look. He finds nothing, and asks support to change him from `user` to `developer`.

That change wouldn't help. The assistant runs on a self-hosted Claude Managed Agents server, where the Files API is in preview and lets people upload images or documents for an agent to use. Both the `user` and `developer` roles reach just two kinds of files: the person's own uploads, and the files of sessions that the person can read. Priya's chart is not Tomás's upload, so he reaches it only if it is among the files of a session that he can read.

Otherwise he can upload his own copy. Only administrators and the server API key reach every file. A deployment with its own authorization service also needs rules for the `file:` actions.